**I've been told that search results from the OpenAlex connector for Claude already include citation counts and abstracts, and that there's a fuller record with more detail. Is that accurate?**

It is, going by OpenAlex's listing in the Claude marketplace. The listing says every result comes back with the title, authors, venue, year, citation count, field-weighted citation impact, open-access link and abstract, and it describes these results as "ready to cite." Full records go further. They include every author with affiliations and ORCID, along with funding, topics and citations by year. If you need each author's affiliation or the year-by-year citation history of a paper, the full record is the place to look.